To keep stored histories small, the author of a weather-aware irrigation controller wrote a cleanup step for its agent loop. After each model turn, the step keeps the text and the tool requests and throws away anything else, especially blocks that look blank. The agent then runs a soil-moisture tool and sends the result back to Claude Sonnet 5.6 through the Messages API.

That cleanup has to go. Responses from Claude Sonnet 5.6 can contain `thinking` blocks, and in a tool-use loop each one must be passed back to the API unchanged. This includes the empty ones: by default a `thinking` block has a signature and no text, so a blank-looking block is normal.

In the Python SDK, the simplest approach is to return the whole content list as the assistant turn, without filtering or rewriting it:

```python
messages.append({"role": "assistant", "content": response.content})
```

The tool result follows in the next message.